No web fetching, no web searching, and calls that may pause for approval: a code-review agent in Claude Managed Agents (beta `managed-agents-2026-04-01`) gets this from one item in `tools` on `POST /v1/agents`. Turn the web tools on only for a job that needs them. Paused calls get `deny` if nobody is watching, and never an `allow` across the board.

```json
{"type": "agent_toolset_20260401", "default_config": {"permission_policy": {"type": "auto"}}, "configs": [{"name": "web_fetch", "enabled": false}, {"name": "web_search", "enabled": false}]}
```

Nesting the policy under `default_config` is how `agent_toolset_20260401` takes it, whereas a neighboring `custom` tool carries `permission_policy` as a top-level key.